# Onboarding conversation: a first cloud session transcript

*Two engineers at a Claude Enterprise organization are setting up a Compliance API client.*

**Mara:** I have a session ID from the remote session list, `cse_01WpQrStUvXyZaBcDeFgHjK6`. How do I read the conversation?

**Devi:** Put the ID in the messages path and send a GET. Cowork running in Anthropic's cloud is one kind of remote session, and this call returns its transcript:

```bash
curl --fail-with-body -sS \
  "https://api.anthropic.com/v1/compliance/apps/sessions/remote/cse_01WpQrStUvXyZaBcDeFgHjK6/messages" \
  -H "x-api-key: $ANTHROPIC_COMPLIANCE_ACCESS_KEY" \
  -H "anthropic-version: 2026-10-21"
```

**Mara:** Mine returned 403 Forbidden. I used our `sk-ant-admin01-...` key.

**Devi:** Admin API keys can't call the session endpoints. You need a Compliance Access Key with the `read:compliance_user_data` scope, and the endpoints exist only for Claude Enterprise organizations.

**Mara:** With the right key, one session works and another gives 404 Not Found.

**Devi:** That status has four possible causes. The session may still be `pending`, it may have been deleted, it may not exist, or it may belong to an organization your key can't read.

**Mara:** In the one that works, `session.user.email_address` is `null`. Is the user record broken?

**Devi:** No. The `session` envelope on this endpoint always sets `user.email_address`, `started_by_user` and `claude_project_id` to `null`. Take them from the list endpoint. `scheduled_task_id` is the same in both places, so either one will do.

**Mara:** And `data` is everything that happened?

**Devi:** It holds user prompts, assistant responses, tool calls and tool results. Thinking blocks and images are left out. Some messages that Claude received aren't there either, and a message with the `user` role wasn't necessarily written by a person.